**Q: I'm new to this. Most of my ideas are scattered across voice notes and meeting transcripts. Can Claude turn that stuff into actual social posts if I use Typefully?**

It can, according to the listing for Typefully, a social media scheduler, on Claude's marketplace. With Typefully connected, you can ask Claude to turn ideas, docs, voice notes, and meeting transcripts into drafts. You can also ask it to draft tweets, threads, and posts, and then cross-post them on each platform, meaning that the writing goes out on more than one network. The platforms named are X (Twitter), LinkedIn, Substack, Threads, Bluesky, and Mastodon. Each draft lands in Typefully for you to review, polish, and publish.